**The short ID of a Claude Code background session**

The short ID is an identifier that every Claude Code background session has, a background session being a full conversation that runs without a terminal attached. Claude Code prints the ID when you start a session with `claude --bg`, and it is also the name of the session's directory under `~/.claude/jobs/`. Shell commands take this ID to manage the session, which helps for scripting or when you don't want to open agent view (research preview).

```bash
claude logs <id>
```